The `anthropic_beta_workspace` documentation for the Anthropic Terraform provider explains how a customer-managed encryption key (CMEK) is validated. The required key configuration includes a separate value used during key validation, unless the organization is on Claude Platform on AWS. On that platform no separate validation value exists: the organization's own key is validated against the Workspace's own `compartment_id`, its encryption compartment identifier, when the key is attached. If the key policy uses the compartment condition, the value must be added to it before the key is attached.